The label `model_binding_mismatch` belongs to the model check, the first test the Claude API applies to a replayed `thinking` block under preserved thinking. Each block's `signature` records the model that produced it, and the check asks whether the model now reading the conversation can read that model's blocks. When it cannot, as after a downgrade, a route to a cheaper model or a fallback, the block is dropped rather than rejected. The result has no `pattern` and no header. It should be reported as reasoning lost through routing, since the history itself was not edited.